Some responses are a point to abandon a thread even though no HTTP error occurred. On Claude message threads (beta, Messages API, header `message-threads-2026-08-12`), a thread is an append-only conversation held by the server, so a later request can't edit the turn that caused a problem. When Claude refuses, build a new create request from your own copy of the conversation, with the triggering turn either dropped or reworded, and don't use the refused response's `id` as `previous_message_id`. The SDK thread helper already behaves this way. The signal to check for is `stop_reason: "refusal"`.